**How do I check the credential on a sandbox-generated image? I converted my PNG to JPEG first and can't find one.**

Inspect the file with any C2PA-compatible tool. The open-source c2patool command-line utility is one option. Point it at the original file that you downloaded through the Files API, since the conversion is what removed the credential from your JPEG.

On the Claude API, the Content Credential on supported media from Claude's code execution tool is a signed manifest embedded in the file's metadata. It is lost through:

- re-encoding
- format conversion
- screenshots
- tools that strip metadata

Because these ordinary steps remove it, the absence of a credential doesn't show that a file wasn't produced with Claude.